The redline document is an on-request output of the vendor-agreement-review skill in Anthropic's claude-for-legal commercial-legal plugin. If the user asks for it, the skill instructs Claude to produce a .docx file with tracked changes and to use the docx skill to build it. Each change carries a comment citing the playbook position behind it, the playbook being the legal team's own set of contract positions recorded in the plugin's CLAUDE.md.